**After a prompt injection arrives through a tool**

Injected instructions in a tool's output may have been acted on by the time you notice them. In a Claude API conversation on a preserved thinking model such as Claude Sonnet 5.6, inspect the tool calls made after that output and reverse the ones that need it. The injected text itself should be swapped for a brief note like "Removed." Deleting the whole block would leave its `tool_use` unanswered, which is why the `tool_result` block remains:

```json
{
  "role": "user",
  "content": [
    { "type": "tool_result", "tool_use_id": "toolu_01", "content": "Removed." }
  ]
}
```